Some Claude models don't require data retention, and a developer might expect requests to them to stay outside any special data arrangement. On Claude Platform, that expectation fails when the request goes to a workspace with Enterprise Frontier Safeguards (EFS) in effect. Such requests are included along with all the others, since the workspace, not the model, sets the boundary. EFS is Anthropic's beta Zero Data Retention offering for eligible organizations that use Claude's most capable models.